What a beta header once did for code on Claude Opus 4.1 and Claude Opus 4.5 is declared on the tools themselves with Claude Opus 5.6. Take `fine-grained-tool-streaming-2025-05-14` out of the request, then decide which user-defined tools require fine-grained streaming and mark each of those with this setting:

```text
eager_input_streaming: true
```

If that header was the last beta feature the request depended on, the call should move to the standard Messages method of the SDK.